**Our CEO likes AI but has a dozen other priorities. How would Anthropic's readiness matrix rate our leadership buy-in?**

That description matches the middle level. The readiness matrix in Anthropic's Enterprise AI Transformation Guide has a dimension called executive commitment, and it places an organization at "Growing capability" (a score of 3-4) when the CEO is interested but has competing priorities. The level below, "Building foundation" (1-2), applies when AI is viewed as an IT project. The top level, "Transformation ready" (5-6), applies when the CEO is championing AI with a multi-year commitment. Executive commitment is one of eight dimensions whose scores are added into the overall readiness total.